Where a browser or desktop agent's requests go depends on the SDK client you construct. To run the beta browser or computer toolset on a supported platform such as Claude Platform on AWS or Claude Models on Google Cloud, build that platform's SDK client. To call the Claude API, use the `Anthropic` client, written `Anthropic()` in Python and `new Anthropic()` in TypeScript:

```typescript
import Anthropic from "@anthropic-ai/sdk";

const client = new Anthropic(); // calls the Claude API
```